**Decision Guide: Does Background Remover Fit the Request?**

Three questions show whether an image task matches Background Remover, a plugin in the Claude marketplace, as its listing describes it.

**1. What is being asked for?**
One of the plugin's two components, named background-remover, is described as being for use whenever a person makes any of three requests: to have the background of a photo or image removed, to get a cutout (the subject separated from everything around it), or to get a transparent PNG of a subject. A person who says "remove the background from this photo of a mug" is making the first request, and a person who says "give me a cutout of the dog" is making the second.

**2. Where is the image?**
The listing says that the plugin works on a photo or image from the user's MegaScenes library. The plugin's other component, Megascenes Background Remover, is the one that connects to megascenes.com.

**3. What should come back?**
Background Remover returns the cut-out subject on a transparent PNG, meaning a PNG image with a see-through background. The background-remover description adds that the result arrives as a finished file, delivered with Background Remover by MegaScenes. Product shots, stickers, profile pictures and designs are the uses that the listing gives for it.

**Example.** A seller keeps a photo of a mug in a MegaScenes library and asks for a transparent PNG of the mug to use as a product shot. The request is one of the three that background-remover covers, the image is in the library that the plugin works from, and a product shot is one of the listed uses.